# Multiple-Choice Quiz: Starting a Claude Managed Agents Session in Python

All questions concern the beta Managed Agents calls in the Anthropic Python SDK.

**1. At what point is an uploaded CSV mounted?**
(a) During `client.beta.files.upload` (b) During `client.beta.agents.create` (c) During `client.beta.sessions.create`

Answer: (c). The file is first opened with `"rb"` and sent with `file = client.beta.files.upload(file=f)`. Session creation then receives `resources=[{"type": "file", "file_id": file.id, "mount_path": "/data.csv"}]`.

**2. Which values are valid for a session's `agent` argument?**
(a) Only `agent.id` (b) Only `{"type": "agent", "id": agent.id, "version": agent.version}` (c) Either one

Answer: (c). In both cases the agent must already exist.

**3. One session mounts a file and another uses MCP credentials. What differs between the two calls?**
(a) `environment_id` (b) `async_tools` (c) `resources` versus `vault_ids`

Answer: (c). Each call passes an `agent`, `environment_id=environment.id` and `async_tools={"type": "enabled"}`. Mounted files go in `resources`; vaults, which hold MCP credentials, go in `vault_ids`.

**4. An agent named `"MCP Agent"` on `claude-opus-5-6` has the `tools` list below. Can it use the built-in web tools?**

```python
tools=[
    {
        "type": "agent_toolset_20260401",
        "default_config": {"enabled": True, "permission_policy": {"type": "auto"}},
        "configs": [
            {"name": "web_fetch", "enabled": False},
            {"name": "web_search", "enabled": False},
        ],
    },
    {"type": "mcp_toolset", "mcp_server_name": "my-tools"},
]
```

(a) Yes (b) No

Answer: (b). `configs` disables both `web_fetch` and `web_search`, and the built-in toolset coexists with the `mcp_toolset` in one list.

**5. That agent runs overnight with nobody watching, and a call pauses. What should the code send?**
(a) `allow` (b) `deny`

Answer: (b). Under the `auto` policy a call may wait for approval, and `deny` is the response for an unattended run. Approving every paused call with `allow` is wrong in any run.